**Getting an inventory of plugin collections in Terraform**

Priya runs infrastructure for a logistics company and manages its Anthropic organization as code. She wants her configuration to see which collections of Plugins exist, so she can stop copying names by hand.

The Anthropic Terraform provider has a data source for this: `anthropic_beta_plugin_marketplaces`. It lists plugin marketplaces, the places where Plugins live, and returns them in `items`, a read-only list of objects.

```hcl
terraform {
  required_providers {
    anthropic = {
      source = "anthropics/anthropic"
    }
  }
}

data "anthropic_beta_plugin_marketplaces" "all" {}

output "marketplaces" {
  value = data.anthropic_beta_plugin_marketplaces.all.items
}
```

`terraform init` installs the provider from the Terraform Registry. `anthropics/anthropic` is its only official source address; a provider runs with access to her Anthropic credentials, and one installed from any other address could read them. The provider is in public beta, so breaking changes may require updates to her configuration.